**A git remote changed mid-session counts as untrusted**

Running `git remote add` or `git remote set-url` partway through a Claude Code session leaves that new or repointed remote outside the default trust boundary. Only the working directory, along with the remotes already set up for it at session start, falls inside. Other destinations stay external until trusted infrastructure is configured. This boundary belongs to the auto mode classifier, which reviews Claude's actions in place of permission prompts.